Mei writes documentation tooling for a publisher. Her Claude Code plugin already has a folder layout, and four jobs remain: let it be configured, add a typed shortcut that takes arguments, add a helper that works on its own, and package some know-how that loads at the right moment.

Four skills in Anthropic's plugin-dev toolkit (the Plugin Development Toolkit) match those jobs. The `plugin-settings` skill covers configuration patterns using `.claude/plugin-name.local.md` files. The `command-development` skill covers creating slash commands with frontmatter and arguments, which handles her shortcut. For the helper, `agent-development` covers creating autonomous agents with AI-assisted generation. The last job falls to `skill-development`, which covers creating skills with progressive disclosure and strong triggers. Progressive disclosure means keeping the core documentation lean and placing the depth in detailed references, working examples and utility scripts.